**`projects.tags.update` in the Python SDK**

`client.beta.organization.apps.projects.tags.update` sets or changes a claude.ai project's tags through the Admin API, in beta for eligible Claude Enterprise organizations. It takes the project ID and a `tags` map of tag key names (categories such as `cost_code`) to values. Use names here, not tag key IDs.

```python
client = anthropic.Anthropic()

project_tags = client.beta.organization.apps.projects.tags.update(
    "claude_proj_01KGp4eZNug9ri4kE35RSppq",
    tags={"cost_code": "CC-4410", "team": "research"},
)

for key, value in project_tags.tags.items():
    print(f"{key}: {value}")
```

The `project_tags` response holds `claude_project_id` and all of the project's tags after the change.